**claudeModelID and session.usage after a fallback**

`entry.claudeModelID` shows which model served a response in the beta Swift package `ClaudeForFoundationModels`, where `entry` is a response entry from `session.transcript` of a `LanguageModelSession`. It is useful after a fallback, meaning a declined request that another model took over. For about an hour afterward, the API serves the conversation's next requests straight from the fallback model, and those responses carry no handover record. `session.usage` counts the tokens of the model that served each response, not the tokens of a declined attempt.